**Config review: MCP keys for Claude Desktop on 3P Code sessions**

The proposed change sets three Claude Desktop on 3P configuration keys that govern which MCP servers load in Code sessions:

```json
{
  "strictPluginOnlyCustomization": ["mcp"],
  "allowedPluginMcpServers": [],
  "deniedPluginMcpServers": "https://mcp.example.com"
}
```

**`deniedPluginMcpServers`: must fix.** The value is a bare string, and the key expects a list. When the value isn't a list, Claude Desktop gives the Code session a `deniedMcpServers` list with the single entry `*`, which is a pattern matching every URL. A list that contains an entry the app can't read produces the same `*`. The author meant to deny one address and has produced a deny pattern for all URLs. If nothing needs denying yet, remove the key or leave its list empty. In both cases the app sets no `deniedMcpServers` list.

**`allowedPluginMcpServers`: confirm the intent.** An empty list admits no MCP server from marketplace plugins or from plugins that users install themselves. Adding entries later lets matching URLs connect, but it won't bring back those plugins' local (stdio) servers, because the key admits none of them whatever the list holds.

**`strictPluginOnlyCustomization`: check versions first.** With `["mcp"]`, Code sessions skip the servers that users define on Claude Code's side, even when `managedMcpServers` lists no server. Hold the rollout until all devices have Claude Desktop 19.56994.0 or later. On an earlier version, this key can turn off other settings.

All three keys are applied as Claude Code managed policy, so the reviewer should also check whether a separately deployed Claude Code policy replaces them.